`ifVersion` is the compare-and-set option that Claude Code 2.1.333 gave to mods (plugin code). For files, `$.fs.stat` returns a `version`, and both `$.fs.write` and `$.fs.remove` accept `ifVersion`. For `$.store`, a mod reads a key with its version, then calls `set` or `delete` with `ifVersion`, which acts only while the key stands at that version.

```
$.fs.stat
$.fs.write
$.fs.remove
$.store
```